"Which `using` lines do I need?" asks a new hire working on a museum's audio-guide backend. The C# service is about to use Claude Managed Agents (beta), and the editor's autocomplete keeps suggesting plausible-looking imports.

One pattern in the Anthropic C# SDK answers the question: a Managed Agents type lives in the namespace named after its resource. The resource reached through `client.Beta.Vaults` has its types in `Anthropic.Models.Beta.Vaults`, and agents, environments and sessions follow suit.

```csharp
using Anthropic.Models.Beta.Agents;        // client.Beta.Agents
using Anthropic.Models.Beta.Environments;  // client.Beta.Environments
using Anthropic.Models.Beta.Sessions;      // client.Beta.Sessions
```

With those imports, `BetaCloudConfigParams` is available for an environment and `BetaManagedAgentsModelConfigParams` for an agent. The namespace rule says where to look, but not what each type is called. For an unfamiliar type, the developer should check the exact name in the SDK repository instead of guessing it.